**Pointing Macs at Claude for Government sign-in**

Agency Macs need administrator-deployed managed settings before Claude Code, in early access on Claude for Government, sends users to the gateway sign-in. There are two delivery routes, and each Mac should use just one. With a file, the settings go at `/Library/Application Support/ClaudeCode/managed-settings.json`. With a configuration profile, the file's top-level keys are reproduced, the environment variables under `env` become a dictionary whose values are strings, and the target is the managed preferences domain `com.anthropic.claudecode`.